`anthropic-beta: ce-plugins-2026-09-01` is an optional header on Get Plugin Marketplace, the Claude API endpoint `GET /v1/organizations/plugin_marketplaces/{marketplace_id}` in the Plugins API for Claude Enterprise organizations. The endpoint accepts the header but does not require it. Leaving it out has one consequence: the request then has to carry the `anthropic-version` header, as in this line:

```
anthropic-version: 2026-10-21
```